A freelance developer is wiring up infrastructure for a small travel agency's booking agent. He knows the friendly label that the agency gave its credential store, and he wonders whether that label is enough to fetch the store in Terraform.

It is not. In the Anthropic Terraform provider, a public beta, the `anthropic_beta_vault` data source retrieves a vault, meaning a store of credentials that agents use during sessions. It has exactly one required argument: `vault_id`, a String holding the unique identifier of the vault to retrieve. The human-readable name, `display_name`, is a read-only attribute that the lookup returns, so it cannot serve as the input. He asks the agency for the identifier and passes it in:

```hcl
variable "booking_vault_id" {
  type = string
}

data "anthropic_beta_vault" "booking" {
  vault_id = var.booking_vault_id
}
```

Nothing else in the block is mandatory.